The last question on a tenant survey was an empty box for comments, and a property manager now has two hundred free-text answers about the maintenance portal. He is tempted to skim them and move on. The synthesize-research skill in Anthropic's product-management plugin says to treat open-ended survey responses like mini interview notes. The procedure is to code each response with themes (tag it with the topics it raises), count how often each theme appears across responses, and pull representative quotes for each theme.

The skill adds one more check: look for themes that appear in the open-ended responses but not in the structured questions. Those are things the researcher did not think to ask about. If many tenants write about photo uploads failing and no rating question covered uploads, that theme belongs in this group.